**Finding one model in a long Claude Code model list**

Someone who knows a model's ID but not its display name, or the reverse, can still find it in a long list by typing, because Claude Code 2.1.334 (December 1, 2026) added search that accepts both. It appears once the list passes 25 models, and pressing ↓ is how to get to `s` and the number keys. This search box belongs to the `/model` command.